**Q: My MCP server's parser broke because a sampling result's `content` arrived as a list instead of an object. Is the client misbehaving?**

The client is within spec. In the Model Context Protocol (MCP) schema version 2026-07-28, the `content` field of `CreateMessageResult`, which the client returns for a `sampling/createMessage` request, may be one `SamplingMessageContentBlock` or an array of them:

```ts
content: SamplingMessageContentBlock | SamplingMessageContentBlock[];
```

Your parser needs to accept both forms. The field is inherited from `SamplingMessage`, the type that describes a message issued to or received from an LLM API. `CreateMessageResult` also inherits `role` and the optional `_meta` from `SamplingMessage`, then adds `model` and the optional `stopReason`. These sampling types are deprecated as of protocol version 2026-07-28 (SEP-2577) and remain in the specification for at least twelve months.